An astronomy club's observing helper lets Claude look things up on the web and run calculations. Its Go developer wants a console trace showing each server-side call and whatever came back, but the parsing loop recognizes a single kind of result.

Code execution output can arrive in two block types. `CodeExecutionTool20260521Param` returns `BashCodeExecutionToolResultBlock`. When another tool in the request lists code execution in its `AllowedCallers`, as `web_search_20260209` and later do by default, the output can come back as `CodeExecutionToolResultBlock`. The Anthropic Go SDK separates them with a type switch, and `ServerToolUseBlock` exposes the call itself:

```go
for _, block := range response.Content {
    switch b := block.AsAny().(type) {
    case anthropic.ServerToolUseBlock:
        fmt.Println("tool:", b.Name, "input:", b.JSON.Input.Raw())
    case anthropic.BashCodeExecutionToolResultBlock:
        fmt.Println("bash result:", b.Content.Type)
    case anthropic.CodeExecutionToolResultBlock:
        fmt.Println("code result:", b.Content.Type)
    }
}
```

`b.Name` gives the tool's name and `b.JSON.Input.Raw()` its raw JSON input. In the two result cases, `b.Content` is a union, so its `Type` is checked before other fields.